A freight-quote service has helper agents that call the company's own rate lookup. The developer's handler collects these calls, waits until the session reports that it is idle, and then answers the batch. She is now enabling async tools and wants to know whether the handler can stay.

It has to change. With async tools in a Claude Managed Agents (beta) multiagent session, the client answers each call at its own event, not from an idle event. Subagent requests are cross-posted to the primary thread, so they all arrive on the session stream.

She should move the reply logic out of the idle handler and into the handling of each tool call's event. A custom tool call is answered with `user.custom_tool_result` carrying `custom_tool_use_id`, and an approval with `user.tool_confirmation` carrying `tool_use_id`. The server routes by that id, so `session_thread_id` is not sent back.